**Port 8400 in the self-hosted Claude Managed Agents Compose stack**

Port 8400 is where the Docker Compose stack of self-hosted Claude Managed Agents exposes its server, over plain HTTP. By default, the stack publishes this port only on `127.0.0.1`, the loopback address of the Docker host. One exception depends on the Docker version: under some Docker Engine releases before 28.3.3, machines on the host's local network can reach port 8400 too.